When a tasting note is blocked on a craft-beer rating app, it simply vanishes. People retype nearly the same words several times and then give up.

In production Claude content moderation, blocked input or a flagged response should come with informative, constructive feedback: why the message was flagged and how to rephrase it appropriately. Anthropic's Python examples deliver this through the `explanation` field of the JSON that the Claude API prompt requests, alongside `violation` and `categories`. The prompt asks for the field only when there is a violation. The example function `moderate_message`, which checks a comment against a collection of unsafe categories, returns it as the third value:

```python
violation, violated_categories, explanation = moderate_message(
    comment, unsafe_categories
)

if violation:
    print(f"Violated Categories: {', '.join(violated_categories)}")
    print(f"Explanation: {explanation}")
```

In the beer app, the developer shows that text beside the rejected note so the reviewer can edit and resubmit.